**Reaching a fallback model that the thread wouldn't use**

To fall back to Claude Sonnet 5.5 when a Claude Sonnet 5.6 message thread (Claude API, beta) passed it over, send the whole conversation with no `thread` parameter. The same applies to Claude Opus 5.5 on a Claude Opus 5.6 thread, where it might also be left out. You get no error when this happens, and if no fallback model remains after the requested model refuses, its refusal comes back to you. The cause is that the API skips any fallback model for which it can't rebuild the thread's conversation.